**Q: Multi-turn prompt caching on the Claude API: how do I confirm it's working?**

Check three fields in the `usage` of each Messages API response. When you mark the final block of the final message with `cache_control` on each turn and the setup is correct, they break down this way:

- `input_tokens` is minimal, reflecting the tokens in the new user message.
- `cache_creation_input_tokens` counts the tokens in the new assistant and user turns.
- `cache_read_input_tokens` counts the tokens in the conversation up to the previous turn.

In the Python SDK, you can print all of them from the response that `client.messages.create` returns:

```python
print(response.usage.model_dump_json())
```